`files.data` gives indexed access to the results of a session file listing in the Python SDK for Claude Managed Agents (beta), so `files.data[0].id` is the ID of the first file returned. The `files` object can also be looped over directly to read each `id` and `filename`. The `scope_id` filter needs the beta header shown in `betas`.

```python
files = client.beta.files.list(
    scope_id="sesn_abc123",
    betas=["managed-agents-2026-04-01"],
)
for file in files:
    print(file.id, file.filename)

content = client.files.download(files.data[0].id)
content.write_to_file("output.txt")
```